**Q: I keep seeing the word "artifact" in Claude. What is it, and how do I make sure I get one?**

An artifact is an output you create with Claude, such as a document, a deck, a design, a dashboard or a prototype. It takes shape in a dedicated window next to your conversation, so you work with the real thing instead of scrolling through a long block of code or text in the chat.

Claude makes an artifact when your request is for something that stands on its own, meaning something you'll want to edit, reuse or share rather than read once. If you don't want to leave that judgment to Claude, add "Create this as an artifact" to your message.